To deploy an agent product across a whole company rather than one team, admins need ways to decide who has access, cap spending, observe activity and measure adoption. Anthropic addressed those four needs on April 9, 2026 with role-based access controls (for Enterprise), spend limits set per group, expanded observability through OpenTelemetry, and usage analytics for admins. Together these were the organization controls introduced for Claude Cowork.